**Q: I was going to adjust the task budget on each request as my Claude agent progresses, so it stays in line with the work left. Any downside?**

Yes, a mid-task change to the budget invalidates the prompt cache. Set the task budget once, on the first request of the task, and don't change it afterward.

A task budget is an advisory token budget that the model can see, and the model does the pacing itself. Your job is to choose a good value up front: begin at the 99th percentile of per-task token spend without a budget, and compare higher or lower values across test runs. Task budgets are in beta on the Claude API, have a streaming requirement, and are unavailable on some current models.